**Q: Am I reading this right that relation scoring in the claude-cookbooks knowledge graph evaluation doesn't care which verb links two entities?**

That's correct. In the knowledge graph evaluation in Anthropic's claude-cookbooks repository, a relation counts as a true positive if both canonicalized endpoints match a gold (source, target) pair. The endpoints are the two entities that the relation connects, and canonicalizing them means lowercasing their names and mapping known variants to one form. The predicate, the wording that labels the link, is ignored.

So "commanded" and "was commander of" both count. A semantically wrong predicate such as "destroyed" between the same two entities would count as well.